**MSApps Java LSP: just a skill, nothing running locally?**

No, it has a local part. The MSApps Java LSP plugin in the Claude marketplace lists two items under "What's included". One is the java-lsp skill, which tells Claude to use it when it needs semantic intelligence on Java source, such as compile errors or find-references. The other is a component named java, which the listing marks as "Runs on your computer". Adding this plugin from MSApps therefore brings in something that runs on your own machine alongside the skill.